**What a session with the C# MCP chatbot looks like**

A user who launches the program with a server path, such as `dotnet run -- path/to/server.csproj`, first sees the names of the tools on that Model Context Protocol (MCP) server, printed once the connection is made. An interactive chat follows: the user types queries and Claude's responses are displayed. The session closes when the user is finished and types `exit`. This sequence of connecting, listing tools, chatting and exiting is the behavior of QuickstartClient, the MCP example client written in C# for .NET 10.0 or higher.